An `approved` dictionary, keyed by `call.ID`, parks the custom tool calls that a C# client of Claude Managed Agents (beta) has allowed but not yet run. A call with permission `"ask"` goes in when it is approved, before the confirmation is sent. It comes out when the server echoes the confirmation as a `BetaManagedAgentsUserToolConfirmationEvent` with a non-null `ProcessedAt`, and it runs only if the echo says `"allow"`. A queued echo can still be dropped, so it doesn't count. `Run` is your helper that executes the tool and sends its result.

```csharp
Dictionary<string, BetaManagedAgentsAgentCustomToolUseEvent> approved = [];

case BetaManagedAgentsUserToolConfirmationEvent echo when echo.ProcessedAt != null:
    if (approved.Remove(echo.ToolUseID, out var confirmed) && echo.Result == "allow") await Run(confirmed);
    break;
```